**Briefing: the Expensify plugin in the Claude marketplace**

The Claude marketplace carries a plugin listing for Expensify at claude.com/marketplace/plugins/expensify. Its one-line summary reads "Search and analyze your Expensify data," and the page includes an "Add to Claude" link that opens in a new tab.

*What is offered.* The listing describes the Expensify MCP server, which is the component that links Claude to Expensify. According to the listing, this server lets a user connect Claude directly to their own Expensify account.

*What it covers.* After the connection has been made, the user can put questions about their Expensify data directly from Claude. The listing names nine subjects for those questions:

1. expenses
2. reports
3. reimbursements
4. receipts
5. trips
6. chats
7. tasks
8. invoices
9. spending trends

The range extends past expense records themselves, since chats, tasks and trips appear alongside receipts and invoices.

*Which tools it provides.* Under the heading "Tools," the listing shows three entries for the Expensify MCP server:

- `GetCurrentUser`
- `GetWorkspaceList`
- `Search`

Each tool name is written without spaces and with every word capitalized. Two of the three begin with `Get`, and the remaining one is simply `Search`, the same word that opens the plugin's summary line.